Choosing a model for an agent starts with checking that the identifier is supported. From the Haiku and Sonnet families, the options are `claude-haiku-5-5`, `claude-haiku-4-5-20251001`, `claude-sonnet-5-6`, `claude-sonnet-5-5`, `claude-sonnet-5`, and `claude-sonnet-4-6`. Opus offers `claude-opus-5-6`, `claude-opus-5-5`, `claude-opus-5`, `claude-opus-4-8`, `claude-opus-4-7`, `claude-opus-4-6`, and `claude-opus-4-5-20251101`. Mythos contributes `claude-mythos-5-2`, `claude-mythos-5-1`, `claude-mythos-5`, and `claude-mythos-preview`, and Fable contributes `claude-fable-5-2`, `claude-fable-5-1`, and `claude-fable-5`. Together these make up the supported models for Claude Managed Agents, which is in beta.